`company-profile.md` is a file shared by the plugins in Anthropic's `claude-for-legal` repository:

```
~/.claude/plugins/config/claude-for-legal/company-profile.md
```

The `cold-start-interview` skill of the `ai-governance-legal` plugin looks for it. If the file exists, the skill reads it, shows a one-line confirmation and, once the user confirms, skips the company questions. If it is absent, the skill asks those questions and writes the shared profile following `references/company-profile-template.md` in the plugin root, so that the other legal plugins can skip them.